Before taking a research lab's computers off the Enterprise Admin Console, the lab's administrator asked scientists to copy their important Claude Desktop chats into text files by hand. He knew the chats wouldn't show up after the switch and saw no other way to keep them reachable.

Claude Desktop has an import option for this. Conversations created under the console's configuration remain on each device after it returns to a managed profile, though the app's history under the profile doesn't list them. In the profile he deploys, he sets `claudeAiImport` with `enabled` set to `true`, which lets users import those conversations. For MDM or bootstrap delivery, it goes in the same profile that sets `deploymentMode` to `3p` and `disableDeploymentModeChooser` to `true`.